**Sending a user to an external page from an MCP widget**

The usual browser routes to another page fail inside an MCP app widget, an interactive component that the host renders in a sandboxed chat iframe. Calling `window.open` is blocked by the sandbox attribute, and so is an anchor written as `<a target="_blank">`. Popups and direct navigation are both off limits. Every outbound link instead has to be handed to the host, which opens it in a new tab. The `build-mcp-app` skill in the `mcp-server-dev` plugin gives the required call on the ext-apps `App` object:

```js
app.openLink({url})
```